**Value rules for `ALLOWED_ORIGINS` in the MCP Inspector**

`ALLOWED_ORIGINS`, the MCP Inspector's list of accepted browser origins, requires a scheme on each entry, as in `http://localhost:6274` or `https://inspector.example.com`. An entry without a scheme is dropped with a warning. Leaving the variable blank does not disable the check; the Inspector falls back to its default list. No setting exists that turns origin validation off.